**We send fixed few-shot examples and then a different question on each Claude API call. Enabled automatic caching and the bill went up. How?**

Automatic caching (top-level `cache_control`) puts its breakpoint on the last cacheable block, which for you falls after the one-off question. Every call then pays the cache write premium on bytes that no later call reads back, so it's purely a surcharge. Prompts ending in retrieved rows or other per-request context hit the same problem.

Replace it with an explicit marker where the shared material stops:

```json
"messages": [
  {"role": "user", "content": [
    {"type": "text", "text": "<few-shot examples>", "cache_control": {"type": "ephemeral"}},
    {"type": "text", "text": "<this call's question>"}
  ]}
]
```

The breakpoint now closes the shared portion, and the varying question follows it.